**Signed in with Claude on our website, but Claude can't see our tools**

*A beta tester created her account on our site by signing in with Claude. Then she opened Claude and our connector wasn't there. Did we miss a scope?*

No scope is missing. Signing in to your product, even through signing in with Claude (a Beta Service), doesn't add your connector to the person's Claude. Adding it is a separate action that she still has to take.

Make that action easy: on the page that your product shows right after sign-in, place a **Connect to Claude** button and link it to your connector's listing URL:

```text
https://claude.ai/directory/connectors/SLUG
```

`SLUG` stands for your listing's slug.